Better results without a much larger budget: that is what a product manager at a small publishing-tools company has been asked to deliver. His assistant feature, built on Claude, needs to handle harder editing questions, yet finance will not approve a big jump in spending.

One part of the Code with Claude session "Getting more out of Claude Platform" speaks to this tradeoff. Anthropic's description says attendees will learn to "use the advisor strategy for a cost-effective intelligence boost." The advisor strategy is the session's answer to its goal of boosting intelligence, and the description's word for it, cost-effective, reflects the manager's constraint. It is shown through live demos, in the same session that covers prompt caching and the use of tool search, programmatic tool calling and compaction for long-running agents.